A satellite-imagery company owns a large IPv6 block, a `/28`, and its developer wants one entry that lets the whole block reach Claude. The Admin API's IP allowlist endpoint (beta, header `anthropic-beta: admin-ip-allowlist-2026-10-22`) rejects the write with 400 `ip_allowlist_range_too_broad`.

The broadest range that can be added is `/32` for IPv6 and `/8` for IPv4. The error returns the offending range in `ip_range`, and the developer splits it into narrower ranges, each `/32` or narrower, before resending the full list.

Splitting very finely runs into a second ceiling. The list holds up to 1,000 ranges, and a write that would grow it past that returns 400 `ip_allowlist_too_many_ranges`, which is solved by removing or combining ranges.

A range or list that already exceeds these limits can stay as it is. An over-limit range that gets removed can't be added back.